**Q: For the OAuth client representing our self-hosted Claude Managed Agents deployment, can I just use the deployment's issuer URL as the client ID?**

No, pick any ID other than the deployment's issuer URL. Registering a client is needed only if your authorization server requires one for workload authorization grants. When it does, register it with `private_key_jwt` under the deployment's key set. Allow only the JWT bearer grant type on that client, and accept each `jti` once. The client assertion has your authorization server's issuer URL as its `aud`, and its `exp` falls 150 seconds after its `iat`. If you pasted the key set into the client, replace it at once with each whole new set. Then give the client ID to the operator.